**I ran `ant beta:worker poll` with no `--workdir` and no `--environment-id`, and it started anyway. Where is it working, and where did it get the ID?**

Both have fallbacks. This `ant` CLI command is the worker for self-hosted Claude Managed Agents environments. `--workdir` sets the directory that tools operate in, tool calls are sandboxed to it, and its default is `.`, meaning the directory you launched from. Flags fall back to the environment variables `ANTHROPIC_ENVIRONMENT_ID` and `ANTHROPIC_ENVIRONMENT_KEY`, so your shell likely had them set. Passing `--environment-key` overrides the variable. To be explicit:

```sh
ant beta:worker poll --environment-id env_... --workdir /workspace
```

Other flags include `--unrestricted-paths`, `--max-idle` (default `60s`) and `--log-format`; `ant beta:worker poll --help` describes them.